Kwame keeps an inventory table for a hospital group's IT department, and he wants one row for each group that his automation creates in Claude Enterprise. He needs to choose the columns before running anything.

The example response of Create RBAC Group gives him the layout. This beta Claude API endpoint, `POST /v1/organizations/rbac_groups`, creates a role-based access control (RBAC) group for Claude Enterprise organizations only. Its HTTP 200 example has seven fields:

```json
{
  "id": "rbac_group_012rppKaSVsmTo6NqRDXQXNF",
  "created_at": "2024-10-30T23:58:27.427722Z",
  "name": "Engineering",
  "role_ids": [
    "rbac_role_016J8xVtKpDq3Wy9ZmN2hR4s"
  ],
  "source_type": "direct",
  "type": "rbac_group",
  "updated_at": "2024-10-30T23:58:27.427722Z"
}
```

Kwame can map `id`, `created_at`, `name`, `role_ids`, `source_type`, `type` and `updated_at` to columns. The `type` field holds `"rbac_group"`, and `role_ids` needs a column that can store a list.